A release dashboard that the platform team relied on has vanished. It was a web page published from a Claude Code session, and nobody in the chat channel remembers removing it. Sam, who administers the company's Claude Enterprise organization, wants a record instead of guesses.

The dashboard was an artifact, a live page that Claude Code publishes to claude.ai. On Enterprise plans, the Compliance API's Activity Feed shows who published, shared, or deleted an artifact, so querying it answers Sam's question. To narrow the results, he needs the right activity types to filter by. He opens the Activity Feed reference, expands `activity_types`, and looks for names that contain `artifact`. He then queries the feed with those types to see who deleted the dashboard. The same approach reveals who first published a page or who shared it.